**Noticing a slant in generated stories**

A primary school teacher, Mr. Okafor, uses AI to draft short reading passages. After a dozen of them he senses a pattern in which kinds of characters get which jobs, but he can't name the issue or check for it in any orderly way.

He can turn to "Why does bias exist in AI models?" on Claude Academy. It teaches what bias is and why it may occur, which gives him words for the pattern he half sees. It also provides tactics for spotting bias in AI conversations, which he can apply as he reviews each new passage before class. The item is one of five in the "Capabilities and limitations" part of Claude Academy's "How AI works" collection, alongside items on hallucination and sycophancy.